`CacheControlEphemeral`, the Claude API Java SDK type that marks a cached block, is imported from `com.anthropic.models.messages`. The non-beta content block types sit beside it in that package: `TextBlockParam`, `ContentBlockParam`, `ToolUseBlockParam` and `ToolResultBlockParam`. All five belong with requests sent through `client.messages()`, the non-beta client path.

```java
import com.anthropic.models.messages.CacheControlEphemeral;
import com.anthropic.models.messages.ContentBlockParam;
import com.anthropic.models.messages.TextBlockParam;
import com.anthropic.models.messages.ToolResultBlockParam;
import com.anthropic.models.messages.ToolUseBlockParam;
```